**Q: Is there a separate permission for downloading batch results? I have a reporting job that only pulls output.**

On Claude Models on Google Cloud (Anthropic managed), one IAM permission, `messageBatches.get`, covers both a message batch's metadata and its results. It authorizes these two routes:

```
GET /v1/messages/batches/{message_batch_id}
GET /v1/messages/batches/{message_batch_id}/results
```

The first route reads the batch's metadata, and the second downloads its results. All three predefined roles hold `messageBatches.get`: Admin (`roles/claude.admin`), User (`roles/claude.user`) and Viewer (`roles/claude.viewer`).

For your reporting job, `roles/claude.viewer` is enough to fetch results, and it leaves out the permissions to create, cancel or delete batches. It also means that anyone you make a Viewer so they can check on a batch can read that batch's results too.